# Troubleshooting: MCP results that fail, shrink or turn into a path in Claude Code

**A request to an HTTP or SSE server fails on a very large query.**
Check whether the response passes 16 MiB. At that point Claude Code stops reading and the request fails. The limit counts decompressed data, per JSON response body or per event in an event stream. The fix belongs to the server's maintainer, who should return less data per response, for example by paginating.

**Several calls to a WebSocket server fail together.**
One message over 16 MiB is enough to cause this. Claude Code closes the connection, which fails the calls in progress on that server. The server needs to send less data in each message.

**The middle of a tool's error message is missing.**
When a call completes in the foreground with a result marked `isError: true`, Claude gets the result's text as the error message. Text longer than about 11,000 characters is cut down to its opening 5,000 and closing 5,000 characters. A marker between the two parts reports the number of characters removed.

**The conversation shows a file path in place of the tool's output.**
The call succeeded. A result with no image content that exceeds the MCP output token limit (25,000 tokens by default) is saved in the session's `tool-results` directory under `~/.claude/projects/`, and Claude reads that file when it needs the content. For a foreground call on a tool that doesn't declare `anthropic/maxResultSizeChars`, passing 50,000 characters also sends such a result to a file.